An individual OAuth sign-in, with results limited to the signed-in member's organization, is how access works for one patent search connector in the Claude marketplace. Every member uses their own account, and the connector is available to people who are already users of the service behind it. That service, and the connector's name, is Patlytics.